# Review of a team runbook for Claude Code agent view

A teammate drafted these notes on agent view, Claude Code's research-preview screen for background sessions. The team runs v2.1.246, and each of the four lines describes older behavior.

```text
1. claude agents opens right away in any directory.
2. After dispatching, don't press Enter on the row until it has started.
3. To find an MR's session, put the GitLab URL in the first prompt; look for #1234.
4. claude rm removes the worktree even if another session is running in it.
```

**Line 1.** Version 2.1.225 ended this. In a directory you haven't trusted, `claude agents` brings up the same workspace trust dialog as `claude` before anything else. Say that accepting saves trust for the workspace and that declining exits with agent view unopened.

**Line 2.** The caution dates from before v2.1.246, when `Enter` during worker startup could end the session with `Session <id> was stopped while the respawn was in flight`. That release made Claude Code wait for the worker process and then attach, so the line can go.

**Line 3.** Both halves changed in v2.1.233. A session linked to a GitLab merge request got a `!1234` label in place of `#1234`, and pasting the merge request's URL into the dispatch input began selecting the session. A match required the URL in the first prompt only on earlier releases.

**Line 4.** Version 2.1.227 reversed this. While another live Claude Code session is running inside the worktree directory, deletion keeps the session and the worktree. `claude rm` prints `kept <id>` with a reason that includes the other session's process ID. In agent view, the row reads `not deleted` and the footer explains why.